A quality engineer auditing a part breakdown finds two gaps. One listed hole does not say where on the drawing it came from, and nobody compared the model's size and volume with a hand calculation. Which gap is serious?

In the claude-for-manufacturing plugin's geometry estimate contract, the first gap blocks and the second does not. The `quote-build` skill blocks any feature that has no `source_ref`, because an unsourced feature is an inference. A sourced feature points to its location:

```yaml
- { type: fillet, count: 4, dimension: "R0.250 in", tolerance: "±0.005 in", tolerance_driver: false, surface_finish: null, reading_basis: general_note, source_ref: "drawing p1, view A, zones A1-A4; general note 1" }
```

A null `model_checks`, the field holding those comparisons, only degrades. In that case `quote-build` continues and says the model was not checked against a hand calculation.